Limits and estimates that you sized for Claude Opus 4.1, Claude Opus 4.5 or Claude Opus 4.6 may fall short after a switch to Claude Opus 5.6. Identical text can turn into more tokens on the newer model, even though each token is cheaper. The matching migration step for Messages API code is to allow for higher token counts, and it is listed only for those three starting models.